**Side by side: project tags and chat and session tags in usage and cost reports**

Claude's usage and cost analytics API can group or filter by a tag in two forms, both part of the beta with header value `analytics-usage-cost-2026-08-24`. `claude_project` reports by project tag. `claude_apps` includes chat and session tags.

**What they share.** The rules for keys and values are the same: in a report request, values are case-sensitive and keys aren't, and a request can filter by up to 20 tag values in total. A parent organization's key, which reports across child organizations, gets a `400` error for either form. The request log rule is the same too. A filter puts its key and value in the URL, so to keep a value out of logs, group by the tag within the grouping limits and pick out that value's rows. The key remains in the URL.

**Where grouping differs.**

| Grouping | `tags.claude_project[<key>]` | `tags.claude_apps[<key>]` |
| --- | --- | --- |
| With `claude_project_id` only | `1d` or unset, `1h`, or `1m` | `1d` or unset |
| With one more tag, daily buckets | Up to 31 days if both are project tags | Up to 3 days with any other tag |

The 3-day cap arises because a second tag, project tags included, puts a `claude_apps` grouping under the limits for grouping with another dimension. Apart from these two differences, it has the project tag limits.

**Whether members can use a tag on chats.** Not every tag key is open to them. Call List Project Tag Keys with an Enterprise Admin API key that has the `read:project_tags` scope, and read `allow_on_chats_and_sessions`. A value of `true` means that members can add that tag to chats and sessions.